**Keeping a human check on redacted commands in Claude Code**

A hook that strips `sk_live_` keys from Bash commands can either let you review each cleaned command or run it with no prompt. To see and approve the rewrite first, after which it runs with the secret removed, have the PreToolUse hook (the one that fires before the call) set `permissionDecision` to `"ask"` and supply the new input in `updatedInput`:

```
permissionDecision: "ask",
updatedInput: (.tool_input | .command |= gsub("sk_live_\\w+"; "REDACTED"))
```

Choosing `"allow"` removes that review, and it does so for any command that matches the pattern.